**Keeping a local copy of compliance review cases current**

Three kinds of change matter when mirroring compliance review cases from the Claude API: a case arrives, a case closes, or Anthropic sends a notice about it. One query to the beta List Review Cases endpoint finds all three. Remember the highest `updated_at` read so far and request everything from that time onward in ascending update order. Read each page, use `id` to match cases you already hold, and update the remembered timestamp after the final page, never earlier. The filter that carries it is `updated_at[gte]`:

```
GET /v1/compliance/review/cases?updated_at[gte]=2019-12-27T18:11:19.117Z&order_by=updated_at&order=asc
```